**Q: A coworker told me to open "Customize" to set up connectors, but my Claude Desktop sidebar has nothing by that name. We're on Claude for Government. Did it get removed?**

It was renamed. In Claude Desktop connected to Claude for Government, the sidebar item is **Plugins**, and earlier versions of the app call the same item Customize. Your coworker is probably on an earlier version or remembers the old label.

Despite the name, Plugins covers three things: your plugins, your connectors, and your skills. Connecting Microsoft 365, installing a plugin your organization offers, and adding a skill all start there. If you open it and a connector, plugin, or skill that you expected isn't there, ask your organization's owner.